**Is a matter's history file in the corporate-legal plugin an append-only log with the newest events first?**

It is. The matter-workspace skill in Anthropic's claude-for-legal repository defines each matter's `history.md` as an append-only event log and puts the most recent entry at the top. A new matter's log starts with one dated entry:

```markdown
## [YYYY-MM-DD] — Matter opened

Intake completed. Slug: `[slug]`. Status: active.
[Any initial context worth preserving beyond matter.md — e.g., "Opened in response to inbound MSA draft from [counterparty]."]
```

The seed therefore captures that the intake interview finished, the slug that names the matter's folder, and the active status. Its final line leaves room for opening context that `matter.md` doesn't already hold.